**What's the URL and auth for listing Claude user profiles on Google Cloud, Anthropic managed?**

Use the `claude.googleapis.com` host with your project in the path, and authenticate with a Google access token from `gcloud`:

```bash
curl https://claude.googleapis.com/v1/projects/$ANTHROPIC_GOOGLE_CLOUD_PROJECT/locations/global/claudeOrganization/invoke/v1/user_profiles \
    -H 'anthropic-version: 2026-10-21' \
    -H "Authorization: Bearer $(gcloud auth application-default print-access-token)"
```

Set `ANTHROPIC_GOOGLE_CLOUD_PROJECT` to your project. The List User Profiles path, `/v1/user_profiles`, is appended after `locations/global/claudeOrganization/invoke`. The bearer token in the `Authorization` header is the output of `gcloud auth application-default print-access-token`, and the `anthropic-version` header is set to `2026-10-21`.